To give Claude Cowork a direct connection to a team's Slack workspace, the claude.com plugin marketplace lists a plugin that relies on the official Slack MCP server. Claude Cowork sits on one side, the workspace sits on the other, and the server carries the connection between them. The marketplace names this plugin Slack.